A game studio's build-automation agent has gathered a year of instruction files, saved notes, and wrapper text. The developer moving it to Claude Fable 5.2 has already set `effort` to `high` and run evals at `medium` and `xhigh`. He intends to copy the instruction folder across unread.

The second migration step is to read all of it: system prompts, skills, agent files, memory files, notes, and text from the harness, the code that runs the agent. In Anthropic's testing, some instructions designed for earlier models raised cost, caused side effects, or stopped having an effect on Claude Fable 5.2. Each such practice should be removed or tested.

He finds a line saying "answer directly without deliberating," which doesn't stop Claude Fable 5.2 from thinking at `medium` and above, so he removes it. He also deletes outdated cautions and tests tasks without the token budget his harness displays.